**Capping both cost and traffic for a free tier**

A meditation app is adding a free tier with Claude-written daily reflections. The product owner has two worries: the monthly bill, and a burst of free-tier requests crowding out paying users. Her engineer has put the free tier in its own Claude Platform workspace, a separate area of the organization that can have resource limits assigned to it. He set a cap on one Claude Console page and marked the ticket done.

Half the job may remain. A workspace has two kinds of limit, spend limits and rate limits, and the Claude Console puts them on different pages. Configuring one page doesn't take care of the other. To address both worries, he sets the free-tier workspace's spend limit on one Console page for the bill, then sets its rate limits on the other page for the traffic.